**Am I right that Manatal's Claude plugin has dedicated tools for jobs and for candidate matches, and not only for candidates?**

You are right. The Manatal plugin for Claude lists two job tools, `create_job` and `get_job`, for creating a job and retrieving one. On the matching side it lists `get_match`, which retrieves a match, and `list_match_stages`, which lists match stages. These correspond to what Manatal's listing in the Claude marketplace says users can do in plain language: create and review jobs, and match candidates to open roles. A related tool, `add_candidate_to_job`, adds a candidate to a job.